**`high` as the default choice before `xhigh` or `max`**

`high` effort is the recommended starting point for Claude Fable 5.1, and running at `high` is the simplest approach for requests that ask for a long deliverable. At `xhigh` and `max`, the model might draft the deliverable in its thinking and then repeat it in the reply, which adds waiting time and output tokens. Move up to those levels only for requests where you have measured a gain in quality.